**Seeing how five AI services answer about a brand**

How do ChatGPT, Gemini, Perplexity, Claude and Google AI Mode respond when a brand comes up? Markifact says, in its Claude marketplace listing, that it offers a way to check the answers these services give about a user's brand. Claude appears twice in this arrangement: it is where the plugin is used and also one of the five services checked. The tool that does the checking is Markifact's AI Search Visibility MCP, listed as the plugin AI Search Visibility by Markifact.